Three volunteers maintain the planting-advice assistant for a farming cooperative. Code changes go through pull requests, but the Claude agent's settings change whenever someone calls the API, and nobody can say afterwards what the prompt looked like last month.

The `ant` CLI's `ant apply` command moves those settings into the repository. It reads files and creates or updates Claude API resources from them. Six kinds are covered: agents, environments, skills, memory stores, deployments, and vaults. Since each definition is a file beside the code, a prompt edit gets the same review as any other change.

The volunteers need CLI version 1.30.0 or later. They write the agent as a file and run:

```bash
ant apply agents/crop-advisor.md
```

The command shows a plan for approval and writes `claude-lock.json`, which they commit so the next run updates the same agent.